**Decision guide: someone has offered you a stake in Anthropic**

Use these questions when a person or fund offers you a way to invest in Anthropic.

*What should your starting assumption be?* Assume the offer is invalid. Anthropic's advice is that anyone offered a way to take part in an investment in the company, even indirectly, should presume it is invalid and would be investing at their own risk.

*Is the offer a fund promising indirect access?* Some investment funds market themselves with a line such as "You can't invest in Anthropic directly, but invest with us and we'll get access for you." Anthropic says such funds are most likely relying on mechanisms meant to circumvent its transfer restrictions, which are rules in its bylaws that make unapproved sales or transfers of its stock void.

*Does the seller say the deal is built to get around company rules?* A claim that a transaction was structured to avoid company restrictions is one of the signs that Anthropic tells people to treat with particular caution. It should increase your suspicion rather than reassure you.

*Can the seller show board approval?* Ask for documentation that Anthropic's Board of Directors approved the transfer. A seller who cannot produce it is another case where Anthropic urges special caution.

*Have you checked the offer independently?* Whatever the seller's answers, Anthropic strongly encourages two steps before you invest in anything that claims to offer its stock. Verify that the offering is legitimate using official regulatory databases, and get independent legal and financial advice.